A genealogy site turns a family's records into a short written history using the Claude API. Visitors see a spinner, then the whole story appears at once. The developer has been recording how soon Claude produces its first words and wonders why improving that number pleases nobody.

The number is time to first output (TTFT), the wait until the first text or tool call appears after any thinking. It works best when a person watches the reply stream in, as in a streaming chat. In an app that doesn't stream, first-output timing means little until it does, and this site holds everything back until the end.

Two routes are open. The developer can add streaming, after which TTFT describes what visitors see, or measure time to last token (TTLT), the time until the full task is finished. If the developer still picks TTFT, `/claude-api latency-optimize` uses that choice and states this limit plainly.